Whether Claude's code really needs to call a self-referencing tool is the question that picks the workaround on the Claude API. If it does, the reference cycle must come out of the tool's `input_schema` before programmatic tool calling (calls made from code, using `code_execution_20260120` or later) will accept it. If it does not, the schema can stay and the tool can be limited to direct calls by dropping `allowed_callers` or giving it the value `["direct"]`, while neighboring tools keep using programmatic calls. Either route clears the 400 error reading `Circular $ref detected`.